Spellbook, a legal AI company that launched in 2022, had grown to 5,000 customers and 250 employees by the time of Anthropic's case study about it. The case study says that growth accelerated after Spellbook launched its Claude-powered features. Its customers were spread across 80 countries and ranged from law firms to in-house legal teams.